**Q: Academy enrollments for my organization: what can I do with them from Rust? Can I enroll someone?**

You can list enrollments, but that accessor has no method for creating one. In the Anthropic Rust SDK, the beta accessor `client.beta().organization().academy().enrollments()` has a single method, `list(EnrollmentListParams)`.

The call sends `GET /v1/organizations/academy/enrollments`, a path with no ID segment in it. Awaiting it returns `Page<BetaAcademyEnrollment>`, a page whose items are `BetaAcademyEnrollment` values. The accessor chain has two steps after `organization()`: first `academy()`, then `enrollments()`.

```rust
// params: EnrollmentListParams
// returns Page<BetaAcademyEnrollment>
client.beta().organization().academy().enrollments().list(params).await
```